**Can any organization use the Claude Tag API?**

*I assumed the Claude Tag API was generally available to everyone. I want to script our settings and then switch on read-only mode. Is there anything to check first?*

Check your organization type, because that assumption is wrong on two counts. Only Claude Enterprise organizations can use the Claude Tag API, and the API is still in beta. Its beta header value is:

```
experimental-claude-tag-2026-10-21
```

If you are on Claude Enterprise, your plan fits the intended pattern: scripts or Terraform configuration call the Claude Tag API to set values, and read-only mode, an organization setting, limits manual changes to Claude Tag in claude.ai and Slack.